Can you list ahead of time every site your agent needs? In Claude Managed Agents (beta), that question decides the sandbox's outbound access. If you can, choose `limited`, put the hosts in `allowed_hosts`, and open more access where needed by setting `allow_package_managers` and `allow_mcp_servers` to `true`. If you cannot, `unrestricted` opens all outbound access apart from a general safety blocklist. Both modes are set through the cloud environment's `networking` field.